**Improving how Claude routes difficult tickets**

Some customer support tickets fall outside the ordinary pattern and are harder to send to the right place. A developer who uses Claude for ticket routing can raise its performance on such tickets by showing it examples of them. Anthropic's Claude Cookbook guide on retrieval augmented generation (July 2, 2024) includes this point among its evaluation questions for Claude 3-era models, where it is described as providing examples of edge cases.